The portfolio-rebalance-review skill in Anthropic's Claude for Financial Advisors plugin tells Claude never to save a portfolio built on positions the advisor didn't supply. The only book its writes may carry is the set of holdings gathered in Step 1, together with any proxy or exclusion the advisor named for a position that wouldn't resolve. Stand-in, sample and illustrative positions are barred under the household's name or any other name, however clearly they are labelled.